**Q: Our backend creates Claude Managed Agents sessions on Bedrock with an IAM role. When an MCP server wants a user sign-in, we get a tool error and never see an elicitation event. Bug?**

That is the defined behavior. An elicitation is an MCP server's request for a person to act, for example to sign in, before it finishes a tool call. The Managed Agents beta on Amazon Bedrock sends `agent.mcp_elicitation` only when two conditions both hold:

1. A person created the session.
2. The session's agent names a gateway that takes the person's token.

On any other session, a tool call whose MCP server asks for an elicitation ends with an error result. A session whose `created_by` is a `role_actor` is one such case. Check `created_by`: it needs to hold a `person_actor`, someone who signed in through an identity provider.